Each inventory item in the Claude Security plugin's Early Reachability Audit carries five records: the entry point, the trace, the boundaries the path is early against (reachable before), the configuration required or none, and the reachable lines of code. For the line count, Claude names the counting unit once and counts the project's own code. Large third-party or standard-library closures are named separately, and code lying outside the target is not counted.